A technical writer named Owen noticed that the explanations Claude Code gave him had become choppy and hard to follow. Long ago he had copied a brevity tip from a forum, something like "sacrifice grammar", and he couldn't remember where he had saved it. Searching every file by hand was slow.

The `/doctor prompt-audit` command fits this job. Claude Code 2.1.354 (December 21, 2026) improved it in two ways: it checks saved memories, and it finds writing-style rules, such as "sacrifice grammar", that make Claude's writing worse.

Owen runs it inside a Claude Code session:

```text
/doctor prompt-audit
```

Because saved memories are part of the check, a style rule stored there can turn up in the audit. He reads the findings and removes the rule that was hurting the prose.